A computational definition of success lets a designer decide whether a binder passes before any lab work. One published definition combines a monomer pLDDT (prediction confidence) > 80, an interaction pAE (predicted aligned error) < 10 and a monomer root-mean-square deviation (RMSD) from the design model of < 1 Å. These three marks are the in-silico success criteria of Watson et al. in Nature (2023), the paper on RFdiffusion.